An independent podcast producer knows each episode "costs too much" but cannot say in what sense. He keeps a messy notebook of late nights, draining edits and gear rentals, and he can't tell which of these a new tool would change.

The Production Lens, taught in the Claude Academy course "AI Fluency for creative work", gives that notebook a structure. It has two parts. Production Constraints are the baseline costs of making creative work, and the course divides them into three: Time, Effort and Resources. Technological Complexity describes how technology acts on those constraints. The producer would break an episode's costs into the three constraints, then consider how a given technology affects each of them, which gives him an analysis to base his decision about AI on.